# Four mistaken beliefs about making Claude API responses faster

Latency is the time a model needs to process a prompt and produce its output. The beliefs below lead developers on the Claude API to attack it in the wrong way.

**"Speed should be designed in from the first draft of the prompt."** The better order is the reverse. Write a prompt that does the job well with no restrictions on which model you use or how long the prompt is, then look for time savings. A team that optimizes early may never learn how good the results could have been.

**"The shortest prompt is the best prompt."** Fewer tokens to read and write do mean a quicker reply, so repetition and irrelevant detail should go. Claude models, Claude Haiku 5.5 among them, lack context on your use case, though. Cut an instruction until it is unclear and the model may not make the inference you were counting on.

**"`max_tokens` tells the model how briefly to write."** It is a hard ceiling. Once the response reaches that many tokens, the API stops it, possibly partway through a sentence or a word, and your code may have to clean up the result. The other route to shorter output is to ask for concision in the prompt. Phrase any limit there as a number of sentences or paragraphs: language models count tokens, which makes a word count or word limit less effective.

**"Users have to wait until the answer is finished."** Streaming lets the model start sending its response before the full output is complete. People see text appearing in real time, and that can significantly improve how responsive the application feels.